The sidebar in Claude lets a user start another task while a long financial modeling task is still running. The running task stays listed there with a dot or icon beside it, and that indicator changes when the task needs the user's attention.